**Q: So, odd thing: my chat agent on Claude Managed Agents tried to run a tool that needs permission, I ignored it and typed a follow-up, and nothing is happening. How long until the pending call expires?**

It doesn't expire. A tool call whose event shows `evaluated_permission` as `ask` is paused for confirmation, and it waits indefinitely until your client answers with a `user.tool_confirmation` event.

That pause also explains your stalled follow-up. Without async tools, a paused call blocks new messages to the session, so sending more text won't move things along. Find the tool-use event marked `ask` and answer it with `user.tool_confirmation`. Then change your client so that it responds to each of these events on arrival.